Clients of a self-hosted Claude Managed Agents server stop sending messages during an upgrade, and you need evidence that the new release works before letting them continue. Postponed tasks, like replacing exposed secrets, wait on the same evidence. You get it by starting a session and having the agent run a command. A command that runs clears you to proceed. A release that fails to start or a command that fails to run sends you to troubleshooting first, with rolling back the upgrade reserved for a cause that you can't fix.